The team behind a warehouse inventory assistant is choosing where to run a long-lived Claude agent. One engineer prefers the Claude API, and another wants Claude Platform on AWS. Their shared requirement is that their server hears about it when a restocking job stops or pauses, without repeatedly checking its status.

That requirement is met by Claude Managed Agents webhooks, which are notifications of major state changes sent to the developer's endpoint. They are available on two platforms: the Claude API and Claude Platform on AWS. On both, webhooks come through the Managed Agents API, with beta status for all models. Webhook availability therefore doesn't decide the platform choice. The relevant events are `session.status_terminated`, sent when a session ends from an unrecoverable error or is archived, and `session.status_idled`, sent when the agent awaits input. The required beta header is `managed-agents-2026-04-01`.